Keiko's SSH session in Claude Desktop keeps failing, and the contractor who runs her remote server has asked for the app's logs. On her Mac she chose **Help > Troubleshooting** and then **Show Logs in Finder**. Now she needs to know what to attach and whether she can send it as is.

Selecting that item makes Claude Desktop save a zip file of its logs in the Downloads folder. The same happens with **Show Logs in File Explorer** on Windows and **Show Logs in File Manager** on Linux. The menu item is also how to get `ssh.log`, Desktop's record of its SSH connections.

Keiko should look through the files in the zip before she emails it to the contractor. The logs can include names and other details from her environment.